An engineering manager named Aiko returns from two days of meetings and wants to reconstruct what the automation did on a teammate's pull request. She considers writing a script that searches the comments for a fixed phrase such as "pushed a fix."

PR Steward, the agent that works on GitHub pull requests in repositories where it's on, leaves a readable trail. It posts a comment headed **Claude PR Steward** when it first starts on a pull request, and a progress comment before and after each piece of work. One posted before a fix might read:

```text
The unit-tests check failed on test_parse_date. I'll find the cause and push a fix.

– Claude PR steward · Settings
```

Claude writes the progress comments, so their wording varies. A search for one exact phrase can therefore miss some, and Aiko does better to read them in order.